`claude_artifact_folder_created` and `claude_artifact_folder_moved` are Claude Compliance API activity types for folders that hold artifacts. The first records a new folder, whether inside another folder or in none. The second records a folder being moved into, out of or between other folders. Artifacts and folders inside a moved folder travel with it, but GET `/v1/compliance/activities` does not record them as moves of their own.